Two separate questions govern how a vaulted environment-variable secret is used in Claude Managed Agents: which hosts may be sent the real value, and which parts of the request may carry it. Answering one does not answer the other. The host question is settled by `networking.allowed_hosts` on the credential. The request-part question is settled by `injection_location`, whose `header` and `body` booleans hold for every allowed host alike.